**Q: I think Zoom's embedded web client lets me test whether virtual backgrounds are supported before I offer the option. Is there really a method for that?**

There is. In Zoom Meeting SDK Web Component View (`ZoomMtgEmbedded`), `client.isSupportVirtualBackground()` checks support. Two other methods manage the background itself: `client.setVirtualBackground()` sets one from the image URL you pass, and `client.removeVirtualBackground()` removes it. The Component View skill of the partner-built Zoom plugin in anthropics/knowledge-work-plugins awaits all three, including the support check:

```javascript
// Check support
const isSupported = await client.isSupportVirtualBackground();

// Set virtual background
await client.setVirtualBackground(imageUrl);

// Remove virtual background
await client.removeVirtualBackground();
```